**My request bodies to Claude are enormous because I inline a big regulatory filing as base64. Any way to slim them down?**

Upload the PDF with the Files API and point your `document` block at the resulting `file_id`, the identifier for the uploaded file. The request then carries a reference in place of the encoded document, which keeps the payload small. In the Python SDK the upload looks like this:

```python
client = anthropic.Anthropic()

with open("/path/to/document.pdf", "rb") as f:
    file_upload = client.files.upload(file=("document.pdf", f, "application/pdf"))
```

A smaller payload is not a guarantee of success: a request with a large PDF can still fail before the page limit, even through the Files API, and splitting the document into sections is the remedy to try. Confirm as well that your platform accepts `file_id` sources.